A graduate student uses Claude Code in the desktop app, connected over SSH to her lab's compute server. A labmate who works in the terminal told her to open the permissions dialog and pick the tab for trusted hosts, but she finds no such tab.

Nothing is broken. In the desktop app, `/permissions` has no **Auto mode** tab. That tab belongs to the CLI. To configure auto mode, where a classifier reviews tool calls instead of routine prompts, she edits the `autoMode` block in `~/.claude/settings.json` directly.

Location matters. For a local, WSL, or SSH session, the file to edit is the one on the machine or WSL distribution where the session runs. Hers runs on the lab server, so she edits the file there:

```json
{
  "autoMode": {
    "environment": [
      "$defaults",
      "Source control: github.example.com/acme-corp and all repos under it"
    ]
  }
}
```